**Tracing a parcel lookup through the raw traffic**

After a framework upgrade, a courier company's "where is my package?" bot stops answering. Its developer has only ever seen the framework's helper functions, so the captured traffic to Claude's Messages API is hard to interpret: a single tracking lookup shows up as more than one exchange, and it is unclear what a healthy sequence looks like.

Anthropic's example "Reading the requests of a Messages API tool loop" supplies a reference. It takes one tool call and follows the two requests and responses behind it, field by field.

The developer can isolate one tracking lookup in the capture, line up its requests and responses with the two pairs in the example, and check the fields one at a time to see where the courier bot's traffic departs from the reference.